Lost records and refused requests arrive on different schedules for a platform running Enterprise Frontier Safeguards (EFS, beta) on Claude Models on Google Cloud (Google managed). Refusals come first, after at most 24 hours of grace, and apply to affected end customers' calls to the models that EFS covers. Loss applies to records still unwritten at 72 hours. Fixing access and contacting the Anthropic account team without delay is the expected reaction to the cause of both, an unavailable bucket.